A ranger at a woodland park is preparing a talk for visiting school groups and wants her slides to feel calm and earthy, like the trails she works on. She wonders whether a ready-made look of that kind already exists.

One does, in Anthropic's anthropics/skills repository on GitHub. That repository holds skills, which are folders of instructions, scripts and resources that Claude loads dynamically to improve performance on specialized tasks. Among them is the theme-factory skill, and one of its themes is Forest Canopy. It is described as "A natural and grounded theme featuring earth tones inspired by dense forest environments," which matches the mood she wants.

To read the full definition, she opens this file in the repository:

```
skills/theme-factory/themes/forest-canopy.md
```

It lists the theme's color palette, its typography and the uses it suits best.